Selecting **Verify issuer** in the Connect workload wizard performs a dry run of the issuer configuration while nothing has been created yet. The wizard is the Claude Console's setup flow for Workload Identity Federation, and the issuer is the identity provider being registered. The dry run confirms that Anthropic can fetch the JWKS, the public keys for checking JWT signatures, from the URLs you entered and can parse it. The step is optional, and it surfaces reachability and configuration mistakes early.